Sorting lost-property reports into category, color and location fields should be simple. At an airport services firm, though, Claude Opus 4.7 runs at its top setting for everything, and the bill is large while the labels are barely better.

The top setting is `max`, a level of the `effort` parameter (`output_config.effort`), which controls token spending. On most workloads, `max` on Claude Opus 4.7 adds significant cost for relatively small quality gains. On some structured-output or less intelligence-sensitive tasks it can lead to overthinking. Reserve it for frontier problems and lower the level for the sorting job.

The firm's separate agent for redesigning baggage routing may justify `xhigh` or `max`. At either level, set a large `max_tokens` so Claude Opus 4.7 has room to think and act across subagents and tool calls. Starting at 64k tokens and tuning from there is a reasonable default.